**`compact_before_next_turn` raises `ArgumentError`. I have a compact edit in `context_management`. Related?**

Yes, that is the cause. In the Anthropic Ruby SDK's beta tool runner, `#compact_before_next_turn` (used with the `compact-2026-09-04` beta) raises an `ArgumentError` when the runner's `context_management` param contains a `compact_*` edit.

Reversing the order doesn't get around it. If a compaction is already pending, meaning it is scheduled but hasn't run yet, adding a `compact_*` edit raises the same error. To schedule compactions yourself with `#compact_before_next_turn`, keep `compact_*` edits out of `context_management`.